Account credits are what get used when processing runs or GPU sandbox compute is consumed through VideoDB, a video plugin in the Claude marketplace. That cost condition appears in the plugin's own listing, next to the description of its features for editing, transcribing, summarizing, clipping, subtitling and searching video. Both items, processing and GPU sandbox compute, fall under the same statement about credits.